`/new-sdk-app` is the command of Anthropic's Agent SDK Development Plugin. It is interactive: it guides the user through creating a new Claude Agent SDK application. A project name can follow the command as an argument:

```bash
/new-sdk-app my-project-name
```

The name is optional, so the command also runs on its own:

```bash
/new-sdk-app
```